Tomás maintains a recipe-planning agent on the Claude API. His HTTP client attaches `managed-agents-2026-04-01` to every request. To let the agent remember household favorites between visits, he appended `agent-memory-2026-07-22` to the same list, and now every call that saves or lists those notes comes back with a 400 error.

The two beta headers can't share a memory store request. Memory stores are the beta Claude Managed Agents feature for memory that survives across sessions, and sending both headers on a memory store call returns a 400 on the Claude API, Claude Platform on AWS, and Claude Models on Google Cloud (Anthropic managed).

The fix is a replacement. On memory store calls, Tomás swaps `managed-agents-2026-04-01` for `agent-memory-2026-07-22`. On session endpoints, including attaching a store to a session, he keeps `managed-agents-2026-04-01`.